**Q: We front Amazon Bedrock with our own gateway via `inferenceBedrockBaseUrl`. My understanding is that this only redirects inference, so Claude Desktop on 3P still calls AWS directly to discover models. Still true?**

It depends on the app version and the credential type. By default, Claude Desktop on third-party (3P) with Amazon Bedrock uses `bedrock-runtime.<region>.amazonaws.com` for model inference and `bedrock.<region>.amazonaws.com` for the control plane, which handles model discovery. Setting `inferenceBedrockBaseUrl` replaces the inference host with that URL's host.

In Claude Desktop 19.28495.1 or later, your own gateway's host in `inferenceBedrockBaseUrl` replaces the model discovery host as well. The exception is devices that use an Amazon Bedrock API key. Keep `bedrock.<region>.amazonaws.com` allowed for those devices and for any on earlier versions.